**A resumed session, a deploy or a new plugin can alter a conversation**

Reloading a conversation from storage and rendering it again can change what Claude was already sent. So can restarting or deploying the process, connecting a plugin or MCP server, switching models, and handling sub-agent transcripts. More direct causes are injected reminders or context, media handling, truncation or compaction in the application, and the request builder itself. When one of these changes `messages`, `tools` or `system` between requests, it breaks preserved thinking, the Claude API's binding of each `thinking` block to its conversation on models such as Claude Mythos 5.2.